**Letting someone else run the cycle**

Sam is the only developer at a small events company. His Python script calls Claude, runs whichever tool Claude asks for, sends the result back and repeats. It works, but he no longer wants to be the one who maintains that cycle.

His script is an agent loop on the Claude API: send messages with tools, run any tool Claude requests, feed the result back, and stop when the stop reason is anything but `tool_use`. When a developer writes it by hand, the developer owns the loop and the tools while Claude owns the reasoning.

Managed agents are the option for developers who don't want to own the loop. They run this exact loop on Anthropic's infrastructure. Sam's choice is therefore about who runs the loop: his own code, or Anthropic through managed agents.